Clio applies multiple privacy safeguards when Anthropic uses it for research or for aggregate analysis of product usage. Two of them are minimum aggregation thresholds and automated verification. Their purpose is to ensure that results reveal no information about individuals or about small groups of customers. Clio is Anthropic's system for aggregated, privacy-preserving data analysis, and these safeguards are stated for its research and aggregate uses; the separate safety-focused version produces results linkable to individual accounts.